The "status" column of the Binder Gauntlet developability reference panel records what happened to each reference protein, such as marketed or discontinued. It is public record from labels and company statements and was not re-verified for the back-tests page (`binder-gauntlet/backtests.md`). That page adds that failures rarely publish sequences. The failures and safety cases it could include failed for reasons no sequence descriptor measures: pre-existing antibodies to a single-chain Fv (antibody variable-region) framework and an intravitreal route, efficacy, and portfolio decisions.